**Java, Claude Managed Agents previews: does each incremental chunk tell me what kind of event is being generated?**

The kind is announced up front. In Claude Managed Agents (beta), a stream that opts in to event deltas (`eventDeltas` in Java) first gets `event_start` when a previewed event starts generating. It carries the upcoming event's `type` and `id`, spelled `Type` and `ID` in C# and Go.

The chunks are `event_delta` events. Each brings incremental content and names its previewed event through `event_id`, which is `eventId` in Java, `eventID` in PHP and `EventID` in C# and Go. Remember the type from `event_start` under its ID, then look it up as chunks arrive. Both event types are stream-only and are never persisted.